**A skill version upload that uses the `api-key` header**

The curl call below carries no `Authorization: Bearer` header; the key in `$ANTHROPIC_FOUNDRY_API_KEY` travels in `api-key` instead. Its host is built from `$ANTHROPIC_FOUNDRY_RESOURCE`, its path begins with `/anthropic`, and the skill's files go in `files[]` as multipart form data.

```bash
curl https://$ANTHROPIC_FOUNDRY_RESOURCE.services.ai.azure.com/anthropic/v1/skills/$SKILL_ID/versions \
    -H 'Content-Type: multipart/form-data' \
    -H 'anthropic-version: 2026-10-21' \
    -H "api-key: $ANTHROPIC_FOUNDRY_API_KEY" \
    -F 'files[]=@/path/to/file'
```

This is the Create Skill Version request as made on Microsoft Foundry.